Four roles cover the Agent Development Life Cycle for Agentforce. Turning requirements into Agent Script `.agent` files falls to `adlc-author`. Scaffolding Flow/Apex metadata and deploying agent bundles is the platform engineering work of `adlc-engineer`. Plan-mode orchestration of the life cycle belongs to `adlc-orchestrator`, while testing and optimization from session trace analysis go to `adlc-qa`. All four agents come with the Claude marketplace plugin Agentforce ADLC.